Kwame, an operations director, is about to link his company's document system to Claude. He wonders whether an intern asking Claude a question could see folders meant for managers.

On Team and Enterprise plans, adding a custom connector (a link to a remote Model Context Protocol server) doesn't connect everyone at once. Each user individually connects to the connector and enables it, so Claude can access only the tools and data that this particular user has access to. The intern's Claude would see what the intern can see.

The exception matters for Kwame's choice. If the connector uses a shared credential, such as an API key, everyone who uses the connector gets that credential's access. A key that opens manager folders would open them for the intern as well.